Passing betas with a Claude API Message Batch from PHP involves no new names to learn, since the beta path mirrors the standard `$client->messages->batches`. The named argument `betas:` is taken both when the batch is submitted with `create()` and when its output is read with `resultsStream()`. In the PHP SDK these beta methods live under `$client->beta->messages->batches`.

```php
$batches = $client->beta->messages->batches;
$batch = $batches->create(requests: [...], betas: [...]);
// once processingStatus === 'ended'
$entries = $batches->resultsStream($batch->id, betas: [...]);
```